**Q: Our config template ships `temperature`, `top_p` and `budget_tokens` to every Claude model. Can I keep them at harmless values for Opus 4.8, or must they go?**

They have to go. On the Claude API, Opus 4.8 returns a 400 for the sampling parameters `temperature`, `top_p` and `top_k`, and for `budget_tokens`, the older token cap on thinking. The same applies to Opus 4.7, Claude Opus 5, Claude Opus 5.5, Claude Opus 5.6, Claude Sonnet 5.6 and Fable 5, 5.1 and 5.2.

The two groups get different fixes. Delete the sampling parameters from the request. Replace the thinking budget with adaptive thinking:

```json
"thinking": {"type": "adaptive"}
```

A template shared across models should therefore leave all four parameters out whenever the target is one of the models listed above.